**Access request ticket: accounts for our Claude connector sign-up project**

**Purpose.** We're launching sign-up from your connector, a Signing in with Claude beta feature that offers **Continue with Claude** in a dialog box when someone adds our connector. Setup is finished and checked on our test server. Next we deploy to the authorization server that our listing uses and test on the connector's claude.ai test page, and only then request Anthropic's review. Both remaining stages use the OAuth app of the live server, not the test app.

**Request 1: one account with two roles, for Ines.** Finding the connector in the Claude Console and requesting its review requires a single Claude account with:

- the Admin role in the Console organization, and
- a role that manages the listing in the claude.ai organization that owns it.

We're on a Team plan, so the second role should be Owner or Primary owner (the same applies on Enterprise). Please don't grant claude.ai Admin instead, because it can't manage listings, and a custom role might not work.

**Request 2: a separate test account, for Kofi.** It must be able to add connectors, and its email address must have no account in our product, so that the test creates one. We'd like a Free, Pro, Max or Ultra plan. On Team or Enterprise, the test might be blocked or might add the connector for the whole organization. Kofi will use a browser that's logged out of our product.

**Why Kofi doesn't use the Console account.** On the app's **Settings** tab, the connector's row under **Connectors** offers **Test sign-in**, which opens the test page as the Console account. Ines will instead select **Copy test link** from the row's menu, and Kofi will open that link as the test account.